*Is it true that Section's AI coach started out on GPT-4 before moving to Claude?*

Yes. Section first prototyped ProfAI, its AI-powered coach, with GPT-4, and in the end chose Claude. Anthropic's case study says the deciding factor was what Section judged to be Claude's superior performance as a strategic thought partner. COO Taylor Malmsheimer put the reason in terms of the learner's experience: "We've found that Claude's feedback and tone better aligns with what we need to create an engaging user experience." This is Section's assessment for its own product.